The skill description is the text that helps Claude determine when to use a skill automatically. For owners who provision skills across a Claude Team or Enterprise organization, meaning they make the skills available to all users from Organization settings > Plugins & skills, the recommendation is to write each description clearly and to make sure it accurately reflects what the skill does. Users can read the description too, by clicking a skill in Customize > Skills to preview it.